**`disableAllHooks` outside managed settings**

Setting `disableAllHooks` to `true` in a non-managed Claude Code settings file, such as `~/.claude/settings.json`, `.claude/settings.json` or `.claude/settings.local.json`, has a partial effect. Project and local hooks are disabled, and in most cases user and plugin hooks are too. Three kinds keep running: managed hooks, Agent SDK hooks, and hooks from plugins that are force-enabled in the managed `enabledPlugins` setting.

```json
{
  "disableAllHooks": true
}
```